**Q: Terraform won't let me destroy my Anthropic MCP tunnel. I'm guessing some safety setting is on by default and I have to turn it off in its own apply before destroying. Is that how it works?**

Yes. The `anthropic_beta_tunnel` resource in the Anthropic Terraform provider has a boolean argument, `deletion_protection`, that defaults to `true`. While it is on, Terraform refuses to destroy or replace the tunnel, either of which would archive it. To go ahead, set it to `false` and apply that change first:

```terraform
resource "anthropic_beta_tunnel" "example_beta_tunnel" {
  display_name        = "Internal MCP servers"
  deletion_protection = false
}
```

Once that change has been applied, Terraform will destroy or replace the tunnel. The resource name and display name above are example values.